A backend developer named Tomás is tired of leaving his code to adjust a release, check an experiment, or change how an AI agent behaves in production. He would like to do those things from the editor where he already works with Claude.

The LaunchDarkly plugin in the Claude plugin marketplace is built for this. It does two things. First, it connects Claude to LaunchDarkly's hosted MCP server, at mcp.launchdarkly.com. Second, it adds skills for two areas: CodeControl, which covers feature flags, targeting and rollouts, and AgentControl, which covers configs for agents. The listing states the purpose: users can control releases, experiments, and AI behavior in production without leaving their editor. Tomás installs the plugin, signs in to LaunchDarkly when prompted, and then asks Claude for the change he needs, for example "Roll out new-checkout to 10% of users in production."